**Q: So Claude has figured out why my ledgers don't match. Does break-trace also say who should deal with it and what happens next?**

It does, through two fields in the JSON object it returns for each traced break. The break-trace skill, part of the GL Reconciler plugin in Anthropic's anthropics/financial-services repository, defines them like this:

```json
{
  "owner": "ops | reference-data | accounting | upstream-system",
  "action": "monitor | adjust | raise-ticket | suppress"
}
```

The `owner` is one of ops, reference-data, accounting or upstream-system. The `action` is one of monitor, adjust, raise-ticket or suppress. In the skill's sample statements, a mapping break is raised to reference-data and a duplicate trade is suppressed. An `action` of adjust names a next step only, because break-trace itself does not post.